A computational chemist sent heavy simulation jobs from the Claude Science desktop app to the group's cluster over SSH and to a Modal account. The administrator, whose organization uses customer-managed encryption keys (CMEK), took it for granted that those jobs traveled through Anthropic and fell under the company's key.

They do neither. Work that members send to their own SSH hosts, Modal account, or scientific model endpoints goes directly there. It isn't under the organization's key or any Anthropic-managed key, so the administrator needs to review how those providers handle data. If she would rather not allow the connections, she can turn them off under **Organization settings** > **Claude Science**.

The standalone desktop app has closed; access ended on December 16, 2026, and on January 8, 2027 for Enterprise.